`client.beta.sessions.events.stream` is the Anthropic Python SDK method for watching a Claude Managed Agents (beta) session as it runs. In a session with an Outcome, where a separate grader agent checks the writer agent's work against a rubric, the stream delivers the writer's tool calls and the grading events. The method takes the session ID and the beta flag and opens as a context manager. The Claude Cookbook's loop branches on `ev.type`.

```python
import anthropic

BETAS = ["managed-agents-2026-04-01"]
client = anthropic.Anthropic()

# session is an existing Managed Agents session with an Outcome defined
with client.beta.sessions.events.stream(session.id, betas=BETAS) as stream:
    for ev in stream:
        if ev.type == "span.outcome_evaluation_end":
            print(ev.result)
```